**Those empty `{}` structs in Go Managed Agents code look like unfinished placeholders. Am I supposed to fill them in?**

No, they work as written. For some Claude Managed Agents options, pointing a union's `Of...` field at an empty struct is itself the selection. Two cases show up in a minimal Go setup:

```go
// On the agent's toolset: picks the auto permission policy
OfAuto: &anthropic.BetaManagedAgentsAutoPolicyParam{},

// On the session's AsyncTools: turns async tools on
OfEnabled: &anthropic.BetaManagedAgentsSessionAsyncToolsEnabledParams{},
```

Keep the leading `&`, since these fields take a pointer. The first line needs Go SDK 1.72.0 or later, and it has a consequence: under `auto`, a tool call may pause until your event loop answers. Unattended runs should answer `deny`, and approving every paused call with `allow` is never acceptable.